Shanelle Chua reviews pull requests for a mobile app team and runs the `/code-review` command in Claude Code before approving anything. She used to see it launch a crowd of helper agents, and after an update it stopped doing so. She wants to know whether something broke.

Nothing broke. Claude Code 2.1.274 changed `/code-review` so that it uses leaner inline review prompts instead of spawning many review subagents (separate helper agents that each take on part of a task). The change applies to every model that has no tuned settings of its own.

So the behavior Shanelle sees depends on her model: if it has no tuned settings of its own, running `/code-review` now does the review through inline prompts, and the missing swarm of subagents is the intended result.